**Finding the C# SDK release that added a Claude 5.5 model**

A developer checking whether an installed Anthropic C# SDK includes a given 5.5 model can compare version numbers. The Haiku model came latest: release 12.54.0 on 2026-10-07 brought `claude-haiku-5-5`. The Sonnet model had arrived nine days earlier, when 12.51.0 on 2026-09-28 brought `claude-sonnet-5-5`. The Opus model was the earliest, with 12.50.0 on 2026-09-22 bringing `claude-opus-5-5`.